**Q: Our finance lead wants a dollar figure. Did IDC put a monetary value on the time developers saved with Claude Code?**

It did. The IDC Business Value Solution Brief for Claude Code, a study sponsored by Anthropic, estimated the saved time at $49.6 million in developer staff-time value per organization per year. That estimate is based on an average of 1,063 developers per organization across the four U.S. organizations studied, so your finance lead should read it against that headcount. The figure values the developers' time, following from the 46.7% average time saving that the teams reported. Anthropic published the estimate on December 3, 2026.